**I'm building a dashboard on Security posture results from the Compliance API. Is each control simply pass or fail?**

Plan for four results, not two. Every control in claude.ai Security posture is `passed`, `failed`, `not_attested`, or `descriptive`, and the current-results endpoint returns the value in `rating`.

A control is `passed` when it meets the recommended value, or when an attestation (a person's recorded statement) of Completed or Accepted risk is in effect. It is `failed` when it doesn't meet the recommended value or has been attested as Failed (`control_failed`). One exception applies in the endpoint response: an automatic control attested as Completed while its check fails comes back `failed`. The remaining two cover unattested manual controls (`not_attested`) and unrated ones (`descriptive`).